Because the `axt-verify` tool never reads keys from the API, a replacement for the ECDSA key of the beta Access Transparency transparency log reaches it only through a new release. Anthropic publishes that release on the same day it begins signing with the new key. Also that day, it reissues the latest checkpoint (the signed statement covering a log's entries) for all organizations, whether or not their logs have gained entries. The shared day is called the switch date.